**Hi, I'm new to Zoom's mail APIs. I'd like my app to organize someone's inbox with labels and set an out-of-office reply. Do the mail write permissions handle that, or only messages?**

They handle both. The Zoom classic OAuth scopes `mail:write` and `mail:write:admin` go beyond emails, drafts and threads, according to the Zoom plugin's scope reference in the anthropics/knowledge-work-plugins repository. For labels, each scope covers creating a new label, updating or patching a specified label, and deleting an existing one. For filters, each covers creating an email filter and deleting a specified filter. Delegates are included too: an app can grant new delegate access on the mailbox and revoke existing delegate access. Your out-of-office case corresponds to the API named "Update mailbox vacation response setting", which is listed under both scopes.